Reads, writes and deletes of objects in an Amazon S3 bucket need logging of their own if you want a record of them for Enterprise Frontier Safeguards, in beta on Claude Platform. That logging is an addition that you have to set up. The basic access review answers a different question, which is who assumed the IAM roles created during storage setup. For that answer, look at the `AssumeRole` calls listed under **Event history** in AWS CloudTrail, in the `us-east-2` region.